`managed-agent-cookbooks/` is the directory in Anthropic's Claude for Legal repository that holds Claude Managed Agent cookbooks, with one subdirectory per scheduled agent:

```
managed-agent-cookbooks/
  diligence-grid/
  docket-watcher/
  launch-radar/
  reg-monitor/
  renewal-watcher/
```

It covers Managed Agent deployment, meaning deployment through the Claude Managed Agents API, and includes `agent.yaml`, leaf-worker subagents, steering-event examples and per-agent security notes.